# Troubleshooting Beta User Profile Calls in the Anthropic Go SDK

In the entries below, `client` is the Anthropic Go SDK client, `ctx` is a `context.Context`, and the ID arguments are strings.

**A test server sees POST when the code updates a profile.** That is the expected verb. `client.Beta.UserProfiles.Update(ctx, userProfileID, params)` sends `anthropic.BetaUserProfileUpdateParams` by POST to /v1/user_profiles/{user_profile_id}. The path separates it from `New`, which posts `anthropic.BetaUserProfileNewParams` to /v1/user_profiles. `Get` uses the same path as `Update` with GET and `anthropic.BetaUserProfileGetParams`. Each of the three returns `*anthropic.BetaUserProfile`.

**The enrollment URL method is hard to find.** It is defined directly on `UserProfiles`, whereas the action URL method is `New` on the nested `ActionURLs` service.

```go
enrollment, err := client.Beta.UserProfiles.NewEnrollmentURL(ctx, userProfileID, body)
action, err := client.Beta.UserProfiles.ActionURLs.New(ctx, userProfileID, params)
```

**The URL params or results fail to type-check.** The two calls use separate types. Above, `body` must be `anthropic.BetaUserProfileNewEnrollmentURLParams`, and `enrollment` is `*anthropic.BetaUserProfileEnrollmentURL`, from POST /v1/user_profiles/{user_profile_id}/enrollment_url. `params` must be `anthropic.BetaUserProfileActionURLNewParams`, and `action` is `*anthropic.BetaUserProfileActionURL`, from POST /v1/user_profiles/{user_profile_id}/action_urls.

**A profile ID was passed to an eligibility list method.** Although these methods live under `client.Beta.UserProfiles.EligibilityLists`, `Get` and `Download` take an `eligibilityListID`, and `List` takes no ID. All three send GET requests:

- `List` reads /v1/user_profiles/eligibility_lists and returns `*pagination.PageCursor[anthropic.BetaEligibilityList]`.
- `Get` reads /v1/user_profiles/eligibility_lists/{eligibility_list_id} and returns `*anthropic.BetaEligibilityList`.
- `Download` reads /v1/user_profiles/eligibility_lists/{eligibility_list_id}/content and returns a raw `*http.Response`.